A partnerships manager has a document titled "NDA" whose confidentiality terms match his team's positions, but page three also bars the company from hiring the other side's staff. He expects a clean pass to signature.

The nda-review skill in Anthropic's `commercial-legal` plugin does not give one. Its scope check runs before the review of NDA-specific provisions, and any non-disclosure agreement with obligations beyond confidentiality is automatically YELLOW, the rating that needs a lawyer's eyes, regardless of the NDA-term analysis. Claude is told to flag the non-NDA provision, here a non-solicit, and to say: "It's more than an NDA. Route for attorney review."

The skill also instructs Claude not to silently push a document through NDA triage when its substantive obligations are a services agreement, a term sheet, or a covenant package labeled as an NDA.